An append-only history, in which new messages are added at the end and earlier content is left unedited, stops new Claude API conversations from failing with the 400 `invalid_request_error` "The block is bound to a different conversation." Its protection does not reach a conversation that already contains an edit. That history fails identically each time it is resent, even once the code responsible for the edit has been corrected. Such a conversation continues only by stripping thinking blocks or by using the beta `"drop_block"` setting.